Zocks is the example meeting-intelligence tool in the `/pre-meeting` skill of Anthropic's Claude for Financial Advisors plugin. According to that skill, Zocks has no "prep" endpoint. Its MCP (Model Context Protocol) connector exposes only atomized reads: contacts, meetings, per-meeting AI results and insights. The finished brief that Zocks's own product UI generates is not among them, so the skill tells Claude to build the picture of the household's meetings itself.